`name` is the single required argument of the `anthropic_rbac_group` resource in the Anthropic Terraform provider. It is a String that holds the name of the RBAC (role-based access control) Group, and uniqueness is not enforced on it. A minimal configuration sets nothing else:

```terraform
resource "anthropic_rbac_group" "example_rbac_group" {
  name = "Engineering"
}
```

Here "Engineering" is only a sample value for the group's name.